**Q: One engineer needs a different cap than the rest of his seat tier in Claude Enterprise. Can I give him his own and undo it later? I'd rather not leave him with no limit afterward.**

Set a per-user override with `POST /v1/organizations/spend_limits` in the Claude Enterprise Admin API. The override pins that member to a specific limit on usage credit spending, regardless of what he would otherwise inherit from his seat tier, his group or the organization-wide default.

To undo it, delete the override with `DELETE /v1/organizations/spend_limits/{spend_limit_id}`. Deleting returns him to the inherited limit. Both calls need an Admin API key with the `write:spend_limits` scope. The API is in public beta for organizations on Enterprise plans with usage credits enabled.